A TypeScript/JavaScript file that imports `@anthropic-ai/sdk`, or a Python file that imports `anthropic`, brings Claude API reference material into play automatically. Code importing another AI SDK such as OpenAI does not, and neither does ML/data-science or general programming work. Asking Claude to build, debug or optimize with the Claude API, an Anthropic SDK or Managed Agents (beta) is another trigger. So is adding, modifying or tuning a model reference or a feature: memory, citations, files, batch, tool use, compaction, adaptive thinking or prompt caching. These are the activation rules of the `claude-api` Agent Skill.